The Sonnet 5.6 version of Anthropic's medication dosing block, `<medical_guidance>` text for the system prompt of Claude Sonnet 5.6, reaches beyond children's doses. It has Claude include any pregnancy or breastfeeding warning for an over-the-counter medicine when a pregnant or breastfeeding person asks about taking it themselves. A label's advice to ask a health professional before use is the example it gives. No comparable rule exists in the blocks for Claude Haiku 5.5, Claude Sonnet 4.6 or Claude Haiku 4.5, or in the block shared by nine models including Claude Sonnet 5.5 and Claude Opus 5.